**Replay code that carries a rejected async result (Python)**

A replay rebuilds a Claude Messages API message thread (beta) from the history your code saved. After a continue request with an async tool result fails with 404 `thread_not_found`, put that result into a new create request. Keep this path reusable: the new thread can expire as well, and some threads return the error on each request with a later result.

```python
reply = client.beta.messages.create(
    model="claude-opus-5-6", max_tokens=16000,
    system=SYSTEM,  # your system prompt
    tools=tools,  # including the wait tool
    messages=history + new_messages,  # new_messages holds the result
    thread={"type": "create"},
    betas=["message-threads-2026-08-12"],
)
```